A script written for an early Claude model could work on one day and fail on every call the next, because a retired model answers all Claude API requests with an error. That happened on July 21, 2025, when Anthropic retired three models at once. The models affected by that retirement were Claude 2.0, Claude 2.1 and Claude Sonnet 3.